Cursor scope in the Claude Compliance API is the organization, not the key. A pagination cursor (the saved marker for resuming a paged listing) that was stored before a key rotation therefore stays valid afterward. Scopes can change in a rotation, though. A replacement Console Admin API key also receives the scopes for Safety Cases when the Safety Cases API is available at the moment the key is created.